An architecture firm's offboarding tool removes old workspaces through Anthropic's Compliance API. One removal comes back as a 503 with no further detail, and the tool records "nothing changed" and tells the administrator that everything is still intact.

That record may be wrong. The relevant calls are the project and file deletes for the new projects experience:

```text
DELETE /v1/compliance/apps/projects/{project_id}
DELETE /v1/compliance/apps/chats/files/{claude_file_id}
```

On these deletes, a 503 with no error code in `error.details.error_code` means that the delete might have run in part or in full. The tool should mark the outcome as unknown and retry the request as it would after a timeout.

The check for an error code comes first. A 503 with `deletion_not_run` and `x-should-retry: false`, or one with `organization_data_location_unknown`, is a separate case and an exception to the usual retry rule for 503 responses.